# Removing an organization webhook endpoint with the Claude API

The Claude API has a method named Delete Organization Webhook Endpoint, which removes one webhook endpoint belonging to an organization. It uses the HTTP `DELETE` verb on this path:

```
DELETE /v1/organizations/webhooks/{webhook_endpoint_id}
```

The segment in braces is the method's only path parameter. `webhook_endpoint_id` is a string of at most 2048 characters, and it holds the ID of the endpoint you want gone.

Organization webhook endpoints are a beta feature, so each call has to opt in through the header `anthropic-beta: webhooks-2026-10-07`. Leaving the header off produces a `404`, the same answer you would get if no such API existed. Organizations that have HIPAA readiness enabled cannot use organization webhook endpoints at all.

When the deletion succeeds, the API answers with a `BetaDeletedOrganizationWebhookEndpoint` object, which describes the endpoint that was removed. Two of its fields are the ones to rely on. `type` is a constant that always reads `webhook_endpoint_deleted`, and `webhook_endpoint_id` carries the ID of the deleted endpoint. The parameter you send and the field you receive therefore share a name, which makes it simple to confirm that the reply refers to the endpoint you asked to remove.